After switching on automatic summaries in a travel-planning chatbot, its developer wonders whether the summarizing is free, and where in the response it can be seen.

It is not free. Threshold compaction on the Claude Messages API (beta, header `compact-2026-01-12`) summarizes older context at a token trigger, and doing so takes an additional sampling step. That step counts toward rate limits and toward billing.

The breakdown is in `usage.iterations`, an array with one entry per sampling iteration. On a request where compaction happens, an entry of type `compaction` comes first and the main `message` entry follows. Each reports its own token counts:

```json
"iterations": [
  { "type": "compaction", "input_tokens": 180000, "output_tokens": 3500 },
  { "type": "message", "input_tokens": 23000, "output_tokens": 1000 }
]
```

Here the first entry is the summary of the trip discussion, and the second is the reply the traveler reads.